**New to the app. What kinds of study material can Notability Learn make for me?**

Notability Learn, the AI study layer in the Notability note-taking app, produces three kinds, and Claude writes all of them. Flashcards are generated from your notes, which answered a request users had made for years. Multiple-choice quizzes come with an "Explain This" button, and Claude writes both the questions and the explanations behind that button. Live Smart Notes work from audio: you hit record, and Claude builds a structured summary of the recording in real time. Alison Wu, Product Manager at Notability, said of Smart Notes that students "can simply be present and listen."